`DISABLE_TELEMETRY`, `DO_NOT_TRACK`, `CLAUDE_CODE_DISABLE_FEATURE_FLAGS`, `DISABLE_GROWTHBOOK` and `CLAUDE_CODE_DISABLE_NONESSENTIAL_TRAFFIC` each turn off feature-flag fetching in Claude Code. The `claude import` command is enabled by a feature flag that Claude Code fetches from Anthropic, so setting any of the five keeps the command unavailable. Running it then gives the message that `claude import` "is not yet available in this build".